**Model list**, found under **Models** in the in-app configuration window of Claude Desktop on 3P (third-party inference), holds the Claude models for an Amazon Bedrock deployment. Each entry uses the Amazon Bedrock inference-profile ID, for example `us.anthropic.claude-sonnet-5`. The list is optional in two cases: when the credential is a bearer token, and when it is a credential helper, an executable that prints an Amazon Bedrock bearer token at runtime.